At a media company, platform engineer Aisha routes Claude Code's Amazon Bedrock traffic through her team's own profile, identified by an application inference profile ARN. The profile is backed by Opus 4.8, and she wants long sessions to have the large context window that Opus 4.7 and later get by default on Bedrock.

An application inference profile ARN gets the 1M token context window when a `modelOverrides` entry maps its model to it. `modelOverrides` is the Claude Code setting for routing model versions through your own inference profiles. Aisha therefore adds an entry that maps Opus 4.8 to her ARN. If she later prefers a 200K window, she can set `CLAUDE_CODE_DISABLE_1M_CONTEXT=1`. The 1M default for Opus 4.7 and later on the Invoke API dates from Claude Code v2.1.287.